**Two teammates disagree. One says a Claude Managed Agents environment of type `self_hosted` cuts Anthropic out of the runtime, and the other says it only changes whose container is used. Who's right?**

The second teammate is closer. An environment's `config.type` decides where tools execute. With `"cloud"`, Anthropic runs the container. With `"self_hosted"`, bash, file operations and code run on infrastructure you control.

Anthropic remains in the runtime either way. In a self-hosted environment the agent loop still runs on Anthropic's orchestration layer, and each tool's inputs and outputs still flow to Anthropic's control plane so the model can see results. `web_search` and `web_fetch` are an exception to the container choice, because they run on Anthropic's servers under both types.